The Balance Check row is the last line of the balance sheet in the initiating-coverage skill, part of the equity-research plugin in Anthropic's anthropics/financial-services GitHub repository. Its rule is that Total Assets must equal Total Liabilities + Equity for each year. In the template, every column from 2021A to 2029E reads "OK." Where the two totals do not match, the skill tells Claude to flag the imbalance in red. The check is defined in Step 6 of Task 2, Financial Modeling.